`DELETE /v1/organizations/rbac_groups/{rbac_group_id}/members/{user_id}` removes one member from a Claude Enterprise group through the Admin API. The person remains a member of their organization. The Enterprise Admin API key must have the `write:rbac_groups` scope, and `scim` groups (provisioned by an identity provider) return 400. The response contains `rbac_group_id`, `user_id` and `type`:

```json
{
  "rbac_group_id": "rbac_group_01UvWxYzAbCdEfGhIjKlMn",
  "user_id": "user_01AbCdEfGhIjKlMnOpQrSt",
  "type": "rbac_group_member_deleted"
}
```